The owner of an infrastructure-automation service is filling in a dependency calendar. For each external component she records when it appeared, whether it is still offered and the earliest date it could go away. One row is for Claude Mythos 5.1.

The model's availability details give all three values:

| Field | Claude Mythos 5.1 |
| :--- | :--- |
| Released | September 1, 2026 |
| Status | Active (verification required) |
| Retirement | Not sooner than September 1, 2027 |

"Verification required" means that only organizations verified through Anthropic's verification programs can use the model. The retirement entry is an earliest possible date, so she should record September 1, 2027 as a lower bound and avoid treating it as a scheduled shutdown. When she plans a successor, Claude Mythos 5.2 is the current Mythos model.